Launch week is close for a museum audio-guide app, and everything so far was built in one shared area of the team's Anthropic organization. The lead developer wants a separate area for the live app, created by script, with the on-call engineer given access to it.

That area is a workspace, and the Claude Platform Admin API creates it and fills it in two calls. The first returns the new workspace, and its `id` feeds the second. In Python:

```python
ws = client.beta.organization.workspaces.create(name="Production")
client.beta.organization.workspaces.members.add(
    ws.id, user_id="user_...", workspace_role="workspace_developer"
)
```

The workspace ID goes first, followed by `user_id` for the engineer. The role parameter here is `workspace_role`, and its value in this example is `workspace_developer`, which is spelled differently from the organization-level `role="developer"`. These calls need an SDK release from August 26, 2026 or later and an admin credential, such as an Admin API key in `ANTHROPIC_API_KEY`.